Before any research reaches a client, a supervising partner at a small firm reviews it. Her trainee has begun using Claude for legal questions, and she wants to know whether she can trace an answer back to the material behind it.

With the Legora plugin from the Claude marketplace, she can. Legora's listing states that Claude can ask Legora a question and receive a grounded text answer in return. That answer comes with links back to Legora, and the listing names three purposes for them: citations, source review, and auditability. In practice, Claude puts the trainee's question to Legora, Legora returns text with links, and the partner follows those links to Legora to see the citations and review the sources herself.